**Reviewing an approach before Claude Code begins the work**

Sometimes you want to see what Claude intends to do and approve it first. Claude Code supports this by letting Claude investigate through reading, searching, and running exploration commands, and then having it lay out its proposed changes for you to approve. The work starts only after that step. The permission mode (a session's baseline approval behavior) that works this way is plan mode.